**Connecting and disconnecting Slack for Claude in Slack**

For Claude in Slack, an organization can have a Slack workspace or an Enterprise Grid organization connected to it, and that connection can later be removed. The activity feed of the Claude Compliance API, served by `GET /v1/compliance/activities`, records each of these moments. Establishing the connection carries the type `slack_workspace_claimed`, and disconnecting carries the type `slack_workspace_claim_revoked`.

```
GET /v1/compliance/activities?activity_types[]=slack_workspace_claimed&activity_types[]=slack_workspace_claim_revoked
```